Jamal copied the main class from a multi-model example into his own project and noticed that it never creates an API client or mentions a key. It simply calls two functions that he has not defined.

Those functions are helpers that the Claude Cookbook recipe on the orchestrator-workers pattern (December 19, 2024) keeps in its Python module `util.py`:

```python
from util import extract_xml, llm_call
```

The first, `llm_call(prompt, system_prompt="", model="claude-sonnet-5-5")`, sends a prompt to Claude and returns the text response. The second, `extract_xml(text, tag)`, extracts content from XML tags using regex. Authentication lives in these utilities as well: they read `ANTHROPIC_API_KEY` from the environment.

Jamal needs `util.py` available for import and the environment variable set before the class will run.